A supplier's defective parts got through, and the quality engineer faces three jobs in a row: document the problem, find the cause and look for another source. He wonders whether those steps connect.

They do in Claude for Manufacturing, which links its skills into five chains:

| Chain | Path |
|---|---|
| RFQ to quote | customer-inquiry-intake → data-consolidate → design step in Fusion → quote-build, four gates |
| Inspection to CAPA | ncr-writeup → root-cause-capa |
| Morning plant pulse (scheduled) | data-consolidate → daily-production-report |
| Breakdown to next report | breakdown-diagnosis → daily-production-report |
| Supplier escape to alternate source | ncr-writeup → root-cause-capa → supplier-quote-request |

His case is the last row. `ncr-writeup` writes the nonconformance, `root-cause-capa` ranks candidate causes, and `supplier-quote-request` builds the package that goes out to suppliers.